Source/medium, campaign and channel totals in Google Analytics 4 (GA4) can answer different questions, and acquisition reports can be built on first-user, session or event attribution dimensions. Reconciling those reports and diagnosing why the totals answer different questions is the job of `ga4-acquisition-scope-bridge`, a skill in the Claude plugin GA4 Skills by Automations.app.